**`status.healthy` back at `true`: one task remains**

A `true` in `status.healthy` for a customer-owned storage bucket that had failed means the bucket passed the latest check that reached a result. The field comes from the Claude Admin API request `GET /v1/organizations/external_storage/{external_storage_id}`, sent with `anthropic-beta: efs-2026-10-01`. At that point, let your Anthropic account team know that the bucket works again. With that notice they can confirm whether Anthropic needs to recover data from the time the bucket failed.